A ski resort's operations assistant runs a slow snow-depth model a few times a day. The code that handles pauses picks the first item from the list of active jobs, and one quiet afternoon it crashes because that list is empty.

The handler assumed something that the Claude Messages API doesn't promise. Once the async-tools wait tool (`wait_20261101`) is in `tools`, Claude Opus 4.8 and newer models can call it in any response, even when no tool call is running. The response has a `stop_reason` of `tool_use` and a block such as:

```json
{ "type": "tool_use", "id": "toolu_02", "name": "wait", "input": { "timeout_seconds": 120 } }
```

The application has to answer that call, so its handler needs a path for zero active jobs. The loop must also be hand-written: the SDK's tool runner answers a wait call with its unknown-tool error.